The `materiality-filter` and orchestrator tier is one of three isolation tiers in Reg Monitor, a Claude Managed Agent template for regulatory feeds in Anthropic's claude-for-legal repository. It does not touch untrusted documents, and its tools are `Read`, `Grep`, `Glob` and `Agent`. The gdrive connector is available to the orchestrator only. `materiality-filter` itself is pure computation over two inputs, the JSON returned by the `feed-reader` worker and the regulatory-legal configuration on disk, with no MCP and no web access.